Teams that want Claude's help with campaign planning, content creation and performance analysis over several marketing channels can add a plugin made for that work. The same plugin covers watching competitors, holding a steady brand voice and reporting which efforts are working. Its name is Marketing, and Claude Academy recommends trying it when producing on-brand content in Claude Cowork.